A confident tone, a tidy structure and perhaps citations can all appear in an answer from an AI, yet whether that answer deserves trust remains an open question. That is the starting point of a short video on Claude Academy, which lists those three traits of an AI response and then asks if the response can be trusted. The video is called "Can you trust what AI tells you?"